From request to finished file, an Agent Skills flow in C# stays on the non-beta side of the Claude API. On the way in, the request needs a code execution tool and a container listing the skills. On the way out, the file is downloaded by its id and read as a stream. The names are `CodeExecutionTool20260521` for the tool, `ContainerParams` with `SkillParams` entries for the container, `client.Files.Download(fileId)` for the download, and `ReadAsStream()` on the download's response.

```csharp
Skills = [new SkillParams { ... }]   // set on ContainerParams; fields elided
```